**Is Claude Opus 5 priced higher than Claude Opus 4.8?**

*Budgeting a move to Claude Fable 5.2. Half our services run Claude Opus 4.8, half Claude Opus 5. Do I need two baseline prices?*

One baseline covers both. Claude Opus 4.8 and Claude Opus 5 are each priced at $5 USD per million input tokens and $25 USD per million output tokens, and prompt cache reads on either model cost $0.50 USD per million tokens.

For your comparison, Claude Fable 5.2 charges $8 USD per million input tokens and $40 USD per million output tokens. Its cache reads are cheaper, at $0.20 USD per million tokens. The price of a cache read varies by model, so use each model's own figure in your estimate.